**How do I get the users who belong to an RBAC group?**

*Question:* I have the ID of one of our RBAC groups in Claude and I want to see who is in it. Which API call does that?

*Answer:* Use the List RBAC Group Members endpoint of the Claude API. It is a GET request, with the group's ID placed in the path:

```
GET /v1/organizations/rbac_groups/{rbac_group_id}/members
```

The response lists the members of that RBAC Group. Check your organization type before you build on it, though: this endpoint belongs to the RBAC Groups API, and that API is available to Claude Enterprise organizations only. If your organization is not a Claude Enterprise organization, the call is not available to you.